Subtitles for a film archive come back from Claude with too many timing and phrasing errors, and the lead developer is ready to wire two models together. So far each model has been tried once, at its default effort.

A fuller baseline comes first. Run each Claude model tier at several effort levels on the archive's own tasks and plot score against spend, which gives a curve instead of a single dot. Only if that curve shows a gap that effort can't close should a multimodel strategy be added: an advisor, where a smaller model escalates hard decisions, or an orchestrator, where a frontier model delegates bulk work. Re-run the same suite on the new setup. It has to beat the single model's whole curve, and beating only the default point is not enough.